Three kinds of internal writing get a dedicated guideline file in Anthropic's skill for company communications, and a fourth file covers the rest. A team update on Progress, Plans and Problems uses `examples/3p-updates.md`. A newsletter for the whole company uses `examples/company-newsletter.md`, and answers to frequently asked questions use `examples/faq-answers.md`. Whatever doesn't explicitly match one of those three goes to `examples/general-comms.md`. These four files sit in the `examples/` directory of internal-comms, a skill for Claude in the GitHub repository anthropics/skills.